**Q: How far does my approval reach? I named a budget for `/claude-api latency-optimize`, and now it suggests starting `build-eval`.**

Your budget covers every billed Claude API run that fits inside it and nothing beyond it. Without a named budget or an explicit yes, the claude-api skill's latency workflow runs nothing billed at all.

The hand-over is a separate matter. `build-eval` is one of the guides this workflow can pass you to, and agreeing to a sibling guide only starts it. That guide's sign-offs and its billed runs keep their own yes, so expect to be asked again there. Saying yes to the hand-over is not blanket permission for whatever the other guide spends.